A university research computing administrator approved three cluster hosts in a Claude Desktop managed profile. After the lab's staff signed in to an organization that uses the Enterprise Admin Console and chose it, he could not tell which list of permitted servers was in force.

The setting is `sshHostAllowlist`, the list of hosts that Claude Desktop may connect to for SSH remote sessions. Once a device moves to a console organization, the list from the profile or its bootstrap server no longer applies. The console's list applies instead. If the console shows the key as **Not set**, Claude Desktop uses the list in Claude Code's managed settings on the device.

Timing matters too: at each launch, until the app downloads the console's configuration, the list in Claude Code's managed settings on the device applies. He should enter the cluster hosts in the console and check what Claude Code's managed settings allow.